Claude Fable 5 beat Opus 4.8 on one customer's everyday spreadsheet suite at every effort level, according to that customer's statement on Anthropic's Claude for financial services page. The customer reported that Claude Fable 5 did so with fewer turns and finished runs 25–30% faster. The figures come from the customer's own suite.